Two values must be written into the URL when listing Managed Agents deployment runs on Google Cloud (Anthropic managed): the project, after `projects/`, and the workspace ID, after `workspaces/`. The curl request below fills them from environment variables and sends no workspace header. It is the Google Cloud form of the beta List Deployment Runs endpoint.

```bash
curl https://claude.googleapis.com/v1/projects/$ANTHROPIC_GOOGLE_CLOUD_PROJECT/locations/global/workspaces/$ANTHROPIC_GOOGLE_CLOUD_WORKSPACE_ID/invoke/v1/deployment_runs \
    -H 'anthropic-version: 2026-10-21' \
    -H 'anthropic-beta: managed-agents-2026-04-01' \
    -H "Authorization: Bearer $(gcloud auth application-default print-access-token)"
```